Sessions that fail, end, or lose their `/workspace` files after a rollback are a known hazard in self-hosted Claude Managed Agents. The sessions exposed are those served by the newer release. This can happen when you roll back by redeploying the old release on the migrated database and that old release is 0.16.x or earlier.